**Handling 400 responses from the Claude API's file listing**

*I'm building error handling around `GET /v1/files`. Are there specific 400 codes to branch on, and where in the body do I find them?*

List Files has four of its own, and each arrives with HTTP status 400. The code is the value of `error.details.error_code` in the response body:

- `claude_code_key_creator_not_member`
- `cmek_key_disabled`
- `cmek_key_network_blocked`
- `organization_on_hold`

Since all four share one status, the status alone won't tell them apart, so read `error.details.error_code`. Keep a fallback branch too, because this endpoint, like any Claude API method, can also return the general HTTP errors.